During a pilot, an administrator at a furniture retailer wants a simpler sidebar, with no way for staff to group their work. He worries that removing the grouping would destroy what early testers have organized.

In Claude Desktop on 3P, the managed-configuration key `projectsEnabled` ("Allow projects", a boolean, since version 4.4212.0) lets users group chats and tasks into projects. Setting it to `false` hides projects without deleting them, and they come back when the key is turned on again.

Two things change in the meantime. The tasks and chats from those projects are listed ungrouped. In addition, **Free up space** deletes old ones along with the files that Claude saved in them, so testers should know this before they use that option.